**Avoiding slow Docker image pulls in Claude Code cloud sessions**

When large images make a Claude Code cloud session wait on downloads, move the download out of the session and into environment setup. The environment cache, a filesystem snapshot reused by later sessions, retains images that were fetched during setup. It cannot bring back a running container, since it holds only files, so you ask Claude to start the services again each time. To get the images cached, put `docker compose pull` or `docker compose build` in the cloud environment's setup script.